A pharmacy-training simulator calls `claude-opus-5-5` in fast mode (`speed="fast"`), and when a question is declined, trainees just see an apology. Claude Platform's answer is a fallback model: a model that takes over a request another model refused. The request may need changes for it, and Anthropic documents which models qualify and what to change. Speed is one case. In the Python SDK's client-side middleware, set `speed` to `None`, not `"standard"`. An entry that omits it retries at `"fast"`, which returns a 400 error on a model with no fast mode.

```python
from anthropic import Anthropic, BetaRefusalFallbackMiddleware

client = Anthropic(
    middleware=[
        BetaRefusalFallbackMiddleware([{"model": "claude-opus-4-8", "speed": None}]),
    ],
)

response = client.beta.messages.create(
    model="claude-opus-5-5",
    max_tokens=1024,
    speed="fast",
    messages=[{"role": "user", "content": "How should insulin be stored?"}],
)
print("Served by", response.model)
```

A refused request goes to Claude Opus 4.8 at standard speed. On Claude Models on Google Cloud (Google managed), don't send the `fast-mode-2026-02-01` beta.